**Must the SPIRE OIDC Discovery Provider talk directly to SPIRE Server?**

*I'm setting up Claude API federation, and the node where I'd run the provider can't reach our Server. I thought `server_api` was the only option.*

There is a second option. The provider, which publishes the discovery document and signing keys Anthropic reads for Workload Identity Federation (WIF), accepts either of two configuration blocks. With `server_api`, it connects to SPIRE Server's privileged API socket. With `workload_api`, which takes `socket_path` and `trust_domain`, it gets the bundle from a SPIRE Agent's Workload API.

Your case calls for `workload_api`, since the node has no route to the Server. It is also the right pick when you don't want the provider to have Server API access.